**Got `organization_not_eligible` registering a bucket. Bad bucket details?**

That code is about your organization. When a request to register External Storage (Anthropic's record of your bucket) fails with `error.details.error_code` equal to `organization_not_eligible`, customer-owned storage isn't available to your organization. Customer-owned storage is part of Enterprise Frontier Safeguards, which is in beta.

Registration through the Admin API can also fail for a separate reason, which is approval. An organization may be able to make these requests while Anthropic hasn't approved it to use customer-owned storage. In that case, the response directs you to contact your Anthropic account team.